The controller of a hospitality group closes the books for several subsidiaries that trade in different currencies. Her team asks an AI assistant questions about their NetSuite data, and before approving an add-on she wants to know which topics its guidance covers, especially her mix of entities and currencies.

NetSuite AI Companion is a Claude-compatible plug-in for AI assistants that use NetSuite AI Connector. According to its Claude marketplace listing, it guides those assistants on five things:

1. The correct tool-selection order
2. Output formatting
3. NetSuite domain knowledge
4. Multi-subsidiary and currency handling
5. SuiteQL safety guardrails

The fourth item addresses her main concern directly, since it names both multiple subsidiaries and currency. In her approval note she attributes the five areas to the listing, and she records that the plug-in requires the NetSuite AI Connector Service to access NetSuite data.